**Forbidding unknown fields and explaining known ones in MCP tool input**

A tool input can both refuse fields it does not define and explain the ones it does. The sample `example_search_users` tool in the mcp-builder Node/TypeScript guide (anthropics/skills repository, v1 of `@modelcontextprotocol/sdk`) achieves this with the validation library Zod. A short text is attached to each field through `.describe(...)`, and extra fields are forbidden by closing the object with `.strict()`. The tool's config receives the resulting Zod object directly under `inputSchema`; the guide requires a Zod schema there, not a JSON schema.

```typescript
const UserSearchInputSchema = z.object({
  query: z.string()
    .describe("Search string to match against names/emails")
  // other fields omitted
}).strict();
```